**Is self-hosted Managed Agents only on the Claude API?**

*I'd understood that self-hosted sandboxes for Claude Managed Agents were limited to the first-party API. We're weighing AWS and Google Cloud. Are those out?*

Both are supported. Self-hosted Claude Managed Agents is available in beta on three platforms: the Claude API, Claude Platform on AWS, and Claude Models on Google Cloud (Anthropic managed). The beta header is `managed-agents-2026-04-01`.

Google Cloud comes with one condition to plan for. On Claude Models on Google Cloud (Anthropic managed), you write the worker yourself, meaning the process that picks up and handles sessions from the work queue, and your worker calls the Environments Work endpoints.